Prebuilt tools, MCP tools and custom tools are the three tool categories in Claude Managed Agents, and each has a different party executing it. Prebuilt Claude Agent tools come from `agent_toolset_20260401` and are run by Anthropic, except that in a `self_hosted` environment the developer's worker runs the file and bash tools. MCP tools, granted through `mcp_toolset`, run in Anthropic's orchestration layer and expose what connected MCP servers offer. Custom tools are left to the developer's application, which handles each call and returns the result.